Matching a User who holds any one of several organization roles takes a list of those roles, which the Anthropic Terraform provider combines with OR. An item is kept when its `role` equals one of the listed values. Supplying no values does not turn the filter off, because a list that is empty matches nothing. This repeatable filter is `roles`, nested under `find_one_by` in the `anthropic_organization_user` data source.

```hcl
find_one_by = {
  roles = ["owner", "primary_owner"]
}
```